**When a colon breaks a skill's description**

A frontmatter line like this one in a `SKILL.md` file can load in one agent and fail in another:

```yaml
description: Use this skill when: the user asks about PDFs
```

The value is unquoted and includes a colon, which makes it technically invalid YAML, and this is the most frequent defect in skills authored for other Agent Skills clients. An implementer can recover cheaply by quoting the value or turning it into a YAML block scalar before a second parse attempt. Adding this fallback for malformed YAML lets more skills work across clients.